**Q: I'm on the free tier of Claude. Is downloading my data a paid feature, or can I do it too?**

You can do it too. A data export, which is a downloadable copy of your Claude conversations and account data, is open to individual users on Free, Pro, Max, and Ultra alike.

The rules change if your account belongs to a Team or Enterprise organization. In that case a member can't export their own data by default. An Owner or Primary Owner of the organization has to switch the capability on first, and only then does self-service export become available. Primary Owners themselves follow a separate route and export data for the entire organization.